Before a teammate merges an AWS key change for a sports-recap generator, a developer wants a review checklist so that Anthropic's check on the key passes. For a customer-managed encryption key (CMEK) in AWS KMS, verified from the Claude Console, three questions cover the policy causes of a failure.

- **Where is access granted?** Anthropic's role needs it in the key policy itself. A grant made through IAM instead fails verification.
- **Is the organization right?** The `org_uuid` condition must list the Anthropic organization ID as a UUID, with the `org_` prefix left off.
- **Is every workspace covered?** A `compartment_uuid` condition must list the compartment ID of each workspace that the key is attached to.

The proposed change still has `org_` in front of the UUID, so the developer asks for the prefix to be removed.